**Accounts tag (Zoom Phone API)**

The Accounts tag of the Zoom Phone API holds 4 operations, according to the Zoom plugin's Phone reference. The first, `listZoomPhoneAccountSettings`, lists an account's Zoom Phone settings. The other three share a single path and list, add and delete the phone numbers for an account's customized outbound caller ID.

```
GET    /phone/account_settings
GET    /phone/outbound_caller_id/customized_numbers
POST   /phone/outbound_caller_id/customized_numbers
DELETE /phone/outbound_caller_id/customized_numbers
```